**Claude API stream times out during thinking**

*New to streaming here. On harder prompts my connection to the Claude API dies with a timeout while Claude is still thinking, before any answer text appears. There's a proxy in front of my app, if that matters. What should I change?*

The proxy may matter, because the timer to adjust can be in your client or in the proxy. You have two fixes. One is to reset that timer each time any stream event arrives, so that every event counts as activity and not only the ones carrying answer text. The other is to raise the timeout value so that it allows for the time Claude spends thinking. Check both the client and the proxy to see whose timeout is firing.